**Q: Claude Code says that something "holds characters that you can't see or type". The text looks perfectly normal to me. What does it want from me?**

It needs a decision from you. When a Claude Code error message includes `holds characters that you can't see or type`, the content has characters that don't show up when you look at it, which is why it appears normal.

Tell Claude which way to go: keep those characters, or remove them. A one-line reply does the job, such as "Keep those characters as they are" or "Remove those characters."